A reviewer opening a private equity model can tell what a cell does from its color when the standard convention is used: inputs are blue, calculations are black, and references to other sheets are green. Claude applied this color coding to the Excel investment model in Claude Academy's "Build financial models" example, and it reported that all of the workbook's formulas were functional.